To label one Anthropic TypeScript SDK request with a conversation ID such as `"conv_42"` for OpenTelemetry tracing, leave the message parameters untouched and add a second argument to the call. That second argument carries the request options for that call alone. Within it, the ID is written at `openTelemetry.conversationId`.

```typescript
import Anthropic from "@anthropic-ai/sdk";

const client = new Anthropic();
const message = await client.messages.create(
  {
    model: "claude-opus-5-6",
    max_tokens: 1024,
    messages: [{ role: "user", content: "Hello, Claude" }],
  },
  { openTelemetry: { conversationId: "conv_42" } }, // request options
);
```